**Why shell commands are reviewed when `autoModeEnabled` is `false`**

An administrator who sets `autoModeEnabled` to `false` will still see Claude's shell commands, along with any sub-agents Claude starts, go to the inference provider for review. Starting with Claude Desktop 19.39161.1, this is how a Claude tab session in **Manual** mode behaves when Claude Desktop on 3P connects to Claude Platform on AWS. Changing the configuration does not stop it, because no Claude Desktop setting disables this Manual mode review.